Priya maintains an internal console for a logistics firm's coding agent, built on the TypeScript Agent SDK. Some turns begin with no one typing, and she has been matching on message text to guess what set them off.

The message's `origin`, its provenance field, does this job. A delivery that arrives without a fresh user prompt has `kind: "task-notification"`, and an optional `subkind` says what raised it. Claude Code fills in `subkind` in two cases: Anthropic servers verified where the notification came from, or the application itself declared the message as a scheduled run. Declaring needs TypeScript Agent SDK v0.3.280 or later.

The field requires Claude Code v2.1.213 or later, and its values include `scheduled-trigger`, `peer-send-message` and `external-event`.

```typescript
function source(origin: SDKMessageOrigin) {
  if (origin.kind === "task-notification") return origin.subkind ?? "no subkind";
  return origin.kind;
}
```

Priya's code has to handle a missing value, since many notifications have none.